**New to the EU AI Act here. How does the claude-for-legal inventory tell a provider from a deployer?**

The ai-inventory skill in the ai-governance-legal plugin gives each role a distinguishing test. You are a provider if you develop the AI system, or have it developed, and place it on the EU market or put it into service under your own name or trademark. You are a deployer if you use the system under your own authority, other than for personal non-professional use. The skill describes deployer as the most common role inside companies. Whichever role is chosen, the one-sentence `role_basis` explaining it is tagged `[verify against current AI Act text]`, and the lawyer owns that verification.